When troubleshooting hasn't stopped employees from being signed out of Claude for Intune, Anthropic's managed iOS app for Enterprise organizations using Microsoft Intune, Anthropic support can look up the cause. Send three details: the app version, the affected employee's email address, and the sign-in attempt's time, including time zone. Support may answer with an Intune error code. A missing license is 200, a consent problem is 203, and no app-protection policy is 225.